An individual Claude.ai user who wants initial phase 2 or phase 3 protocol drafts from the sample skill uploads a zip file, which should be reviewed and adjusted first. The path runs from skills in Claude to Add, then to the upload option, and finally to picking the file. The file to pick is `clinical-trial-protocol-skill`, which holds the Clinical Trial Protocol Draft Generation skill.